A classic-car restoration advisor has moved to the beta Messages interface of the Claude API to use compaction. Its Go developer now has a half-written function that walks each reply and tries to rebuild an assistant turn by hand, so the next question about carburettors carries the earlier answers.

That function can be deleted. The Anthropic Go SDK has no `NewBetaAssistantMessage` function; the round-trip method is `.ToParam()` on the response. After a `client.Beta.Messages.New` call, its result is appended to the history, which is a `[]anthropic.BetaMessageParam` held in `params.Messages`:

```go
resp, err := client.Beta.Messages.New(ctx, params)
if err != nil {
    log.Fatal(err)
}
params.Messages = append(params.Messages, resp.ToParam())
```

Here `params` is an `anthropic.BetaMessageNewParams`. The same value, with its longer history, serves for the following request once the user's next message is added.